A common misconception holds that a Claude model ID without a date will route requests to whichever version is newest or performs best. For the 4.6 generation and later, that is wrong: requests reach one fixed snapshot. The confusion is understandable, because these IDs look like the short aliases of the Claude 4.5 models on the Claude API. A dateless ID such as `claude-sonnet-4-6` is the snapshot itself and the canonical ID of its release.